**Letting users browse comparable options in a Claude chat**

Venues to choose between, products to look over, search results, or a gallery of media are all sets of comparable items that people explore by swiping or scrolling sideways. When an MCP App, an interactive UI inside a Claude conversation, needs to lay such items next to each other within the chat, the display mode that fits is the inline carousel.